A team moving from one Slack channel to another might expect Claude's memory, past sessions, and plugin list to follow. In Claude Tag's Terraform provider they don't, and the old channel's removal can't be reversed. So before the move, open the old channel in claude.ai to note configuration that Terraform doesn't display, and export the transcripts you must keep, which refer to the channel by agent ID. The edit that triggers this replacement is a new value in the channel resource's `slack` argument. The API is beta and Claude Enterprise only.